**The first session prepares memory before building anything**

Setup comes ahead of substantive work when a coding project will span several agent sessions. The opening session records the scope as a feature checklist, starts a progress log of finished and upcoming work, and notes any startup or initialization script that the project requires. A session with this job is called the initializer session. It is step one of the multisession software development pattern for the memory tool, the Claude API tool that persists files under `/memories`.